**Questions and answers on repeated and scheduled runs in claude-tag-oncall**

**Which skills does the plugin have?**
The claude-tag-oncall plugin, part of Anthropic's claude-tag-plugins GitHub repository, has six: `oncall-init`, `incident-init`, `incident-investigate`, `incident-sitrep`, `incident-postmortem` and `oncall-handoff`.

**Does an interrupted setup have to be redone from the beginning?**
No. Every step of the setup skill `oncall-init` finishes with a check verified against the real artifact. The run picks up at the first step whose check does not pass.

**How does a new sitrep build on the last one?**
A sitrep is a status report on a live incident. `incident-sitrep` runs in the incident channel, on ask or on a schedule. It locates the previous sitrep, reads the channel and the findings posted since, and re-reads the key signal before posting.

**What does a sitrep contain?**
It is numbered and fits one screen. The parts are a status line, a two-sentence TL;DR, impact with peak and now, since last sitrep, in progress with owners, needs, next update, one chart and links.

**Will a sitrep include Claude's own estimate of recovery time?**
It never carries Claude's own guess at cause or recovery time. Only facts from people in the channel or from Claude's own fresh read are used.

**How do scheduled sitreps differ from requested ones?**
Requested sitreps are posted in the asking thread. Scheduled ones are posted top-level, come hourly or slower, and are shorter. When nothing moved, the post is a "no change" one-liner. They stop by themselves at resolution.

**Who sends versions for other audiences?**
A person does. Customer-facing, exec and support versions are produced for someone to review and send.